A bench microbiologist with twenty years at the hood has never typed a prompt and assumes AI training is meant for programmers. He also rarely has more than a few free minutes while plates incubate. The Claude Academy course AI Fluency for Scientists (beta) is written for him: its audience is working scientists in the life sciences, whether bench, computational or clinical, and it requires no AI experience. Each lesson takes 2 to 7 minutes, so one fits into a short wait. Most lessons are hands-on exercises in Claude, which means he learns by trying prompts himself. His computational colleague down the hall and a clinical collaborator belong to the same intended audience.